A user who finishes setting up Anthropic's employment-legal plugin is meant to leave knowing two things: where the interview answers were saved, and that none of them is final. The answers go into a plain text file at `~/.claude/plugins/config/claude-for-legal/employment-legal/CLAUDE.md`, which the user can open, read and edit by hand. Delivering that message after the configuration has been written is an instruction to Claude in the plugin's setup skill, `cold-start-interview`, published in the claude-for-legal repository on GitHub.